**What Personal Finance in Claude can see, compared with what it can do**

Personal Finance in Claude, announced by Anthropic on November 5, 2026, lets users securely connect bank and card accounts and put questions to Claude in their own words. The feature is easiest to understand by setting its view of an account beside its power over that account.

*What Claude sees.* For each account a user chooses to connect, Claude sees:

- the bank's name;
- the account's name, type, and last four digits;
- balances and credit limits;
- up to two years of transactions.

This applies only to connected accounts. A user who holds a checking account and a credit card but connects only the card gives Claude no view of the checking account.

*What Personal Finance can't do.* Access is read-only, so the feature can't move money, manage it, or invest it.

*What it is for, and what it isn't for.* Anthropic describes the purpose as helping people understand their money. Personal Finance isn't designed to give investment advice.

*What remains with the user.* Having the data in view doesn't make every answer correct, and Anthropic says that Claude can make mistakes in its answers. It recommends two checks. One happens in the chat, by asking Claude which transactions are behind a number. The other happens outside it, by confirming important figures with the bank.